A follow-up review can finish successfully and still have lost its link to the review it was meant to continue. In the Claude Cookbook's scheduled repository reviewer notebook, written with the Claude Agent SDK for Python, that happens when run 2 reports a different session id, fails to name the first review's id, or recalls none of the findings that run 1 reported. Such a cycle still ends with `REVIEW-CYCLE-COMPLETE`, so the completion line alone does not confirm continuity. The lost link is flagged on a separate line, intentionally printed on a completed run, beginning with `RESUME-LINK-BROKEN`.